**Monitoring a bucket with more than webhooks**

A monitoring plan for customer-owned storage on the Claude API needs two habits beyond receiving webhooks. One is confirming that objects show up in the bucket while requests are being sent. The other is a recurring catch-up on missed events, such as once a day. Both exist because a storage event can go missing, which also explains odd sequences: two failure events back to back, or a recovery event that no failure event preceded. The beta organization webhook events concerned are `external_storage.failed` and `external_storage.recovered`.